**Q: I'm new to Claude Code. When Claude stops to ask me something, does it carry on with the rest of what it had lined up? And when will it suggest plan mode?**

As of Claude Code 2.1.345, it doesn't carry on. After Claude asks you a question, any other actions that it had planned in the same reply no longer run. Claude takes your answer and decides again what to do.

Plan mode changed in that version as well. Claude now decides whether to use the Explore and Plan agents, and it suggests plan mode only when the right approach to the task is unclear.